Each morning a scheduled job asks Claude about a ferry operator's timetable file and compares the request with yesterday's. The comparison always says the earlier message cannot be located, and the developer is hunting for a prompt change.

That result, `previous_message_not_found`, is not evidence of a change. Cache diagnostics on the Claude API returns it when no fingerprint is stored for the supplied `previous_message_id`. There are three typical causes: the previous request lacked the `diagnostics` object, it ran in a different workspace, or too much time has passed. Fingerprints expire after a short period, so a long gap is the first suspect for a daily job.

A useful test sends two requests close together, both with `diagnostics` included. To rule out a workspace mismatch, compare the `anthropic-workspace-id` response header on the Claude API, or the workspace ID in the request URLs on Claude Models on Google Cloud (Anthropic managed).